**Q: Fable and Mythos: multiple tool calls per response supported or not? Does the preview model count?**

Supported, and the preview counts. Parallel tool use, where Claude may call more than one tool in a single response, is available on three Fable models and four Mythos models.

The Fable IDs are `claude-fable-5-2`, `claude-fable-5-1` and `claude-fable-5`. The Mythos IDs are `claude-mythos-5-2`, `claude-mythos-5-1`, `claude-mythos-5` and `claude-mythos-preview`.

On any of these seven, a Claude API response with `stop_reason` equal to `tool_use` can contain several `tool_use` blocks. Write your code to answer each block with its own `tool_result`, and put all of those results in the next user message.